Two customers sign up for a stadium event-briefing tool in the same week. At the first, ticketing and catering work in one shared Claude organization. At the second, each department has a Claude organization to itself. How many customer records does the vendor need?

With Linked billing (beta), those records are user profiles, kept in the vendor's own organization to stand for customers. Inside one OAuth app the pairing is one-to-one: an organization links to only one profile, and a profile links to only one organization. The first customer therefore gets a single profile covering all its teams. The second gets one profile for each organization. Two cases change which profile to create: a vendor that has a profile for each person, and a vendor that resells API access.